**`PreToolUse` hooks and auto mode's check with `/ship` and `/steward`**

`PreToolUse` and other tool hooks don't run for `/ship`'s own commit and push in Claude Code, and neither does auto mode's check. During a watch, Claude's ongoing pull request work, they don't apply to the `gh`, `glab` and `git` commands that Claude Code runs itself outside the sandbox, for example to read the pull request. VS Code and the Desktop app add one case: `/ship` can skip the commit and push there if your organization or the repository has a `PreToolUse` or `PermissionRequest` hook on shell commands.